**How do I ask for more throughput on Claude Models on Google Cloud (Anthropic managed)?**

*Hitting rate limits. What's the process, and do I need exact traffic figures?*

Use the form in the Claude Console. Rough estimates are acceptable for the numbers, but every field must be filled in.

1. Open the **Rate limits** page and click **Request higher limits** at the top right.
2. Complete **Which models?**, **Peak tokens per minute**, **What are you building, and why do you need higher limits?**, **Expected monthly spend** (a whole number of US dollars), and **Contact email** (one address).
3. Click **Send request**.

Organizations with HIPAA readiness enabled, a zero data retention arrangement, or customer-managed encryption keys turned on can't use this form. They contact their Anthropic account representative or sales.